**Q: I'm new to this. I added an entry to our self-hosted Agent Proxy's secrets file. How do I get a Claude Tag credential to use it?**

Open the Claude Tag custom connector form and add a credential to a bundle, or replace a bundle credential's secret. First confirm that the **Use secret references from your self-hosted agent proxy** checkbox is selected. Then enter the entry's id where the secret's value would normally go. For a header value, that's the **Secret reference** column.

Anthropic stores the reference in place of the value, and the proxy reads the actual secret. The checkbox requires permission to manage your whole organization and an Agent Proxy key that isn't revoked or expired. Without the checkbox, an id typed into the value field is saved as the secret itself.